One Claude model can carry different identifiers depending on the platform. Claude Opus 5 is `anthropic.claude-opus-5` on Amazon Bedrock but `claude-opus-5` on Claude Platform on AWS. Model IDs are also only one of three naming concepts, since aliases and pinned snapshots exist too. A developer who wants to understand how each of the three works should open https://platform.claude.com/docs/en/about-claude/models/model-ids-and-versions, the Claude Platform page named "Model IDs and versioning".